**Decision guide: start from the Claude model family, then choose Google Cloud or Microsoft Foundry**

Use this guide when the model family is settled, the application needs on-demand compaction, and the choice of platform is between Google Cloud and Microsoft Foundry. On-demand compaction is the Messages API beta that has Claude condense a conversation into a signed `compaction` block when the application asks.

**If the family is Fable,** choose either Google Cloud offering (Anthropic managed or Google managed) or Microsoft Foundry (hosted on Anthropic). All of them list Claude Fable 5.2, Claude Fable 5.1 and Claude Fable 5. Rule out Microsoft Foundry (hosted on Azure), where these versions have no listing.

**If the family is Mythos,** the same three platforms apply, for Claude Mythos 5.2, Claude Mythos 5.1 and Claude Mythos 5. Don't plan on Claude Mythos Preview, which they leave out. The Azure-hosted Foundry list contains no Mythos version.

**If the family is Opus,** the version decides between the Foundry offerings. Claude Opus 5.5, Claude Opus 5 and Claude Opus 4.8 are listed under both. For Claude Opus 5.6, Claude Opus 4.7 or Claude Opus 4.6, the Foundry option is the one hosted on Anthropic.

**If the family is Sonnet,** Azure hosting is open to Claude Sonnet 5.6, Claude Sonnet 5.5 and Claude Sonnet 5. A team that stays on Claude Sonnet 4.6 and wants Foundry needs the Anthropic-hosted offering, the only one of the two that lists it.

Whichever branch applies, the compaction request and later requests carrying the block need the `compact-2026-09-04` beta header.